`coordinate` is the field of `ComputerMouseMoveInput`, the input type of the `mouse_move` tool in the Claude Messages API's `computer` toolset. It is an array of numbers with `minItems: 2` and `maxItems: 2`, so it holds exactly two values. They are given as (x, y), where x counts pixels from the left edge and y counts pixels from the top edge. This input is 200 pixels from the left and 150 pixels from the top:

```json
{"coordinate": [200, 150]}
```